A writing teacher has three units ahead: an opinion essay, a personal story and an explanatory report. He wants the right planning aid for his below-level writers in each. Anthropic's `k12-lesson-differentiation` skill answers this in its English language arts scaffold table, which matches a primary scaffold to the literacy task instead of the grade level. Argumentative or opinion writing gets a claim–reason–evidence frame. Narrative writing gets a story spine or structured story map. Informational or explanatory writing gets a web organizer that leads to a paragraph frame. For writing lessons, the skill keeps the same prompt and writing purpose across the below, at and above tiers, and only the structural support varies.